**Q: Since Claude Sonnet 5.6 has on-demand compaction on Azure-hosted Microsoft Foundry, I took it for granted that Claude Opus 5.6 does too. Safe assumption?**

No. Claude Opus 5.6 is not listed for on-demand compaction on Microsoft Foundry (hosted on Azure), even though Claude Sonnet 5.6 is. The Opus models listed there are Claude Opus 5.5, Claude Opus 5 and Claude Opus 4.8.

Claude Opus 5.6 does support the feature on Microsoft Foundry (hosted on Anthropic) and on both Google Cloud offerings: Claude Models on Google Cloud (Anthropic managed) and Claude Models on Google Cloud (Google managed). On each of these, on-demand compaction, where your application chooses when Claude summarizes the conversation, is a Messages API beta that requires the `compact-2026-09-04` header.